**"Please remove all mannered prose."**

This one-line instruction tends to reduce dense writing from Claude Fable 5.1:

```text
Please remove all mannered prose.
```

A longer version defines the anti-pattern for the model. Mannered prose puts metaphor and flourish where a direct statement belongs, for example "a dial worth turning" in place of "a parameter worth varying". The longer instruction also says to use the literal phrase when one is available. The preferred location is a user message, and the system prompt is the other option.